A TypeScript service that relied on v0 of `@anthropic-ai/sdk` sending a token for its gateway and a key for the Claude API behind that gateway needs a small rewrite for v1. A v1 client holds one credential, so the token stays in `authToken` and the key moves into `defaultHeaders` under `X-Api-Key`.

```typescript
const client = new Anthropic({
  authToken: gatewayToken,
  defaultHeaders: { "X-Api-Key": key }
});
```

Since the Claude API expects one credential for each request, the gateway drops `Authorization` before passing the call along.